Sign in with Claude, the beta feature for using a Claude account in third-party apps, carries a warning about account changes. A person may unlink the developer's app, or may delete their Claude account altogether. Developers shouldn't rely on Anthropic to notify them in either case, so the app's account handling should not depend on such a notice.